At a property management firm, tenants message a maintenance bot built on Claude Platform. The system prompt says "only discuss repair requests," and the bot shows Claude's replies exactly as written. The team hopes this is narrow enough to serve every landlord client with Enterprise Frontier Safeguards (EFS), including clients who aren't eligible.

The category they want is a non-promptable offering: one that reliably limits the instructions to Claude, the output from Claude, or both. A system prompt alone doesn't qualify. Guardrails are what make an offering non-promptable, and a limit counts only if the product enforces it. Tenants here type their own requests, so the team needs guardrails on the output, allowing only answers about a tenant's own repair requests. If the result is unclear, the team should contact its Anthropic account team before going live and treat the bot as promptable until it has an answer.